**API version `2026-10-21` and the credential header**

API version `2026-10-21` of the Claude API comes with SDK and `ant` CLI releases that place the API key in a different HTTP header. Releases for `2023-06-01` sent the key in `X-Api-Key`, and the upgraded ones send it as a bearer token in `Authorization`.

```text
# Before
X-Api-Key: <key>

# After
Authorization: Bearer <key>
```

This change is in the clients. The Claude API accepts a key in either header. Foundry clients are an exception among the SDKs and send `X-Api-Key`.